**Tools in the Claude Agent SDK**

Tools are what let an agent built with the Claude Agent SDK take action. An agent that has none can only answer with text. Once tools are available, Claude can read files, run commands, search code and interact with external services. The Agent SDK, which embeds Claude Code's agent loop in your own Python or TypeScript application, ships with the same built-in tools that power Claude Code.